**A mod's transcript line is missing after `--resume`**

If a line that a Claude Code mod put in the terminal transcript is gone after `--resume`, that is expected, because resuming never brings such rows back. They also disappear at the end of the conversation, after a rewind to a point before the row, and on compaction when the session isn't using fullscreen rendering. In each case the mod shows the row once more with a fresh call to `$.ui.place`, which requires Claude Code v2.1.314 or later.